A team that authenticates with AWS credentials can fetch a memory, a text document in a memory store, by signing the request with curl's `--aws-sigv4` option and adding a workspace header:

```bash
curl https://aws-external-anthropic.$AWS_REGION.api.aws/v1/memory_stores/$MEMORY_STORE_ID/memories/$MEMORY_ID \
    -H 'anthropic-version: 2026-10-21' \
    -H 'anthropic-beta: agent-memory-2026-07-22' \
    --aws-sigv4 "aws:amz:$AWS_REGION:aws-external-anthropic" \
    --user "$AWS_ACCESS_KEY_ID:$AWS_SECRET_ACCESS_KEY" \
    -H "x-amz-security-token: $AWS_SESSION_TOKEN" \
    -H "anthropic-workspace-id: $ANTHROPIC_AWS_WORKSPACE_ID"
```

`$AWS_REGION` appears in both the hostname and the signing string. This is the Claude Platform on AWS form of the beta Retrieve a Memory endpoint.